An owner opening a Business Pulse report first meets the date and a single overall verdict: a 🟢, 🟡 or 🔴 marker with one line such as "Cash healthy, one overdue invoice needs attention." The short TL;DR summary comes next, then Cash & Finance, Revenue & Sales and Pipeline. This Week and Watch List follow, then #1 Priority, and the Appendix closes the report. That sequence is laid down by the output template of the business-pulse skill, part of Anthropic's Small Business plugin.